Because delivery to the Activity Feed can take 2 business days, a verifier for Anthropic's beta Access Transparency transparency log cannot simply continue after the last event it saw. Each scheduled pass therefore rewinds a week, measured by `created_at`, from the newest event the previous pass read, then rebuilds leaves and checks inclusion proofs for the events it pages through. Stragglers and out-of-order arrivals land inside a later window. The cost is scope: only recent events get re-checked, never the full history. This is how `axt-verify run` works, and `--overlap` adjusts its 7-day window.